"Request a review" is the option a Claude user clicks to ask Anthropic's Safeguards team to take another look at an organization that is on hold, meaning paused because of unusual activity. It is clicked on the affected organization, which is listed on the restricted account screen. A user whose own account is in good standing sees the hold noted when logging in to their Claude account.